**Q: Our script finally got signed off and now I have to pass everything to a video editor, which is where things usually get lost. Does the Instagram Reels Skills - Automations.app plugin cover that step?**

It does, through the `reels-editor-handoff` skill. According to the plugin's Claude marketplace listing, the skill compiles the materials for a Reel into a practical editing handoff. The items it gathers are the approved Reel script, the shot list, assets, captions, sound, exports and acceptance tests. The word "approved" in the description fits your situation, since your script has already been signed off. The handoff reaches past the raw ingredients of the edit, because it also includes exports and acceptance tests.